`admin_policy_enforced`, like `access_not_configured`, is an error code that can appear on Google's "Access blocked" page. For someone opening the Claude Console of Claude Models on Google Cloud (Anthropic managed), the page means Google is blocking the Console, which it handles as a third-party app. The person can't use the Claude Console until the Google Workspace or Cloud Identity administrator allows the app. The page can include a message from that administrator or a way to request access.